Each hackathon team at a coding bootcamp gets a temporary workspace on Claude Platform on AWS. The organizer's provisioning script should plug a new workspace into the existing monitoring export on Friday and unplug it on Sunday, without editing the export itself.

The export is a telemetry destination, and two IAM actions handle this job:

| Action | Route |
| --- | --- |
| `AddTelemetryDestinationWorkspace` | `POST /v1/organizations/telemetry_destinations/{id}/workspaces/{workspace_id}` |
| `RemoveTelemetryDestinationWorkspace` | `DELETE /v1/organizations/telemetry_destinations/{id}/workspaces/{workspace_id}` |

Of the nine telemetry destination actions, only these two are not account-scoped. They apply to the workspace named in the route. The other seven need `Resource: "*"`, and a workspace ARN has no effect on them. One condition applies: adding and removing work only on a destination whose **Workspaces** option is **Selected**.